**How does the financial-statements skill in Anthropic's knowledge-work-plugins repo lay out the asset side of a balance sheet?**

Its balance sheet reference format splits assets into two groups, each with a subtotal. Current assets come first, in this order: cash and cash equivalents, short-term investments, accounts receivable (net), inventory, and prepaid expenses and other current assets. Non-current assets follow: property and equipment (net), operating lease right-of-use assets, goodwill, intangible assets (net), long-term investments and other non-current assets. The groups close with "Total Current Assets" and "Total Non-Current Assets", and "TOTAL ASSETS" ends that side. The skill, part of the finance plugin, notes that presenting the most liquid assets first is standard US practice.